Voice dictation in Claude Code can be switched on from settings in two ways. Someone who wants to choose hold or tap mode along with enabling dictation uses the key `voice`. An older form consists of a single key that turns dictation on, and that key is `voiceEnabled`. Neither one is restricted in placement: user, project, local and managed settings files each accept them.